Potential training on a controller's data is the concern raised by vendor contract language permitting data use for "service improvement". For a company reviewing a vendor's Data Processing Agreement as controller, the prescribed response is removal: Claude is told to strike that language and confine the vendor's processing to delivering the service to the company. This rule sits in the controller-side protective review of the `dpa-review` skill, in the privacy-legal plugin of Anthropic's claude-for-legal repository.